**Q: I have in my notes that Claude 3 Opus cost $7.50 in and $37.50 out per million tokens through Anthropic's batch API when it launched. Did I copy that down right?**

You did. In the October 8, 2024 announcement of the Message Batches API, Anthropic priced Claude 3 Opus at $7.50 per million input tokens and $37.50 per million output tokens for batch use. Those figures reflect the API's 50% discount on asynchronously processed queries. Anthropic described Claude 3 Opus there as a "powerful model for complex tasks" with a 200K context window. Of the three models supported at launch (Claude 3.5 Sonnet, Claude 3 Opus and Claude 3 Haiku), Claude 3 Opus had the highest batch prices.